Setting up Claude Code for a game studio, a tools programmer keeps asking one question about each piece he adds: at what moment does Claude actually see it?

Anthropic's May 14, 2026 article "How Claude Code works in large codebases" gives the timing. CLAUDE.md context files load in every session. Hooks, scripts that run at key moments, fire when events trigger them. Skills, packaged instructions for specific task types, load on demand when relevant. Subagents, separate Claude instances, run when invoked. Plugins (bundles of skills, hooks and MCP configs), language server protocol (LSP) integrations and MCP servers are always available once configured.

Two footnotes affect his plan. LSP is reached through the plugin layer. Subagents count as a delegation capability, not a configured extension point.